When a Slack user reports that Claude Tag can't reach a service you connected, start by confirming that the connector covers that channel. Access can be granted on the channel or inherited from a wider scope, and both kinds appear in one place. At `claude.ai/admin-settings/claude-tag`, open **Channels** under **Claude's access** and pick the channel; pick its workspace when the channel is absent from the list. If the connector doesn't appear, add it to the channel, the workspace, or an applicable bundle. The view you are reading is the **Claude's access** table, whose **Inheritance** column gives the origin of each bundle or item.